An organization that wants its MCP server listed where Claude users browse connectors starts by reading the submission guidelines. Next it confirms that the server satisfies the security and compatibility standards. Last, it sends the server in through the developer portal, where it goes for review. Those three steps make up a submission to the Connectors Directory, Claude's catalog of verified and community connectors.